**How strict is Anthropic when comparing my Entra token to the issuer and rule? I left `/v2.0` off one value and kept `api://` on another.**

Both comparisons are exact, so for v2.0 tokens each of those values is a mismatch. Workload Identity Federation with Microsoft Entra ID checks these claims before issuing a Claude API access token:

| Token claim | Must equal | Value for v2.0 tokens |
|---|---|---|
| `iss` | the federation issuer's `issuer_url` | `https://login.microsoftonline.com/<TENANT_ID>/v2.0` |
| `aud` | the federation rule's `audience` | the audience app registration's client ID, `<APP_ID>` |

Your workload requests the resource `api://<APP_ID>`, but the v2.0 token's `aud` is the bare client ID GUID. Decode a real token and copy both values from it. If its `ver` claim reads `1.0`, the v2.0 values above don't apply.